Which Claude models think without being asked when reached from OpenAI SDK code? In Anthropic's OpenAI SDK compatibility layer, which accepts Chat Completions requests on the Claude API, the answer is Claude Mythos Preview along with Claude 5 and later models. Because thinking is already the default for that group, the correct step is to omit the `thinking` field from the request body.